How does a program tell Claude which fields its JSON reply should contain? It sends a JSON schema along with the request, and the response conforms to what that schema lays out. The schema comes from the developer and travels with the call itself. Claude Platform's name for this capability is structured outputs, and its status on the Claude API is stable.